To generate an upload URL for a CodePush update on Bitrise, an AI assistant has the tool `codepush_generate_update_upload_url`. Updates can be read with `codepush_get_update` and `codepush_list_updates`, and their status checked with `codepush_get_update_status`. Patching is handled by `codepush_patch_update` and deletion by `codepush_delete_update`, while metrics come from `codepush_get_metrics`. The Claude marketplace lists these seven tools under its mobile CI/CD plugin named Bitrise MCP.